**Narrowing the work between two scripts**

Checking budget exceptions for three employees instead of eight was possible because Claude saw the first result before deciding what to call next. In a Claude Cookbook run from November 24, 2025, `claude-sonnet-4-6` read stdout listing Alice Chen, Carol White and Grace Taylor as above the $5,000 standard budget. It then wrote a fresh Python script that queried `get_custom_budget` for ENG001, ENG003 and ENG007 and nobody else. Working through successive code execution steps like this is part of Programmatic Tool Calling, the Claude API feature that lets Claude's code invoke tools.